**Q: API bill looks higher than last month. Where in the Console do I look?**

Two pages in the Claude Console show what a Claude Console organization uses and spends:

* **Usage page:** platform.claude.com/spending/api-usage
* **Cost page:** platform.claude.com/spending/cost

Since your question is about money, begin with the Cost page, then compare it with the Usage page to see how much the organization used. Both belong to a Claude Console organization, the kind used for building with the Claude API. The Analytics dashboard at claude.ai/analytics is a separate view, which shows how people use Claude in a Claude Enterprise organization.